A logistics company's security engineer has built a scanner that approves or blocks employee prompts to Claude. The scan itself takes about four seconds, yet some requests still run out of time, and she cannot see where the rest goes.

Her scanner is an AI security server for Inference hooks, a Claude Enterprise-only feature in which Anthropic posts each governed request to the organization's HTTPS endpoint and waits for an allow or deny verdict. The verdict timeout is not a budget for scanning alone. Connection, TLS handshake, request, and response all have to fit inside it.

The default is 5,000ms, so a four-second scan leaves roughly one second for everything else. Her administrator can set the value anywhere from 1 to 10,000ms. Prompt frames and tool call frames use this same timeout. She can shorten the scan, ask for a higher setting, or do both.